**An incremental sync recipe for local transcripts, please**

*The previous run started at 12:00 UTC. What do I send next?*

Send a time a few minutes before that start, so the windows overlap. On the Claude Enterprise Compliance API, `updated_at.gte` returns local sessions (those on users' machines) whose last call is at or after the bound:

```bash
curl --fail-with-body -sS -G \
  "https://api.anthropic.com/v1/compliance/apps/sessions/local" \
  -H "x-api-key: $ANTHROPIC_COMPLIANCE_ACCESS_KEY" \
  -H "anthropic-version: 2026-10-21" \
  --data-urlencode "updated_at.gte=2026-07-09T11:55:00Z"
```

Deduplicate the sessions on `id`, fetch their transcripts again, then deduplicate messages on `id`. Never send exactly 12:00. New calls become queryable after a short processing delay, so a session whose final call was still indexing at that instant would be missed without any error, and no later run would return it.